"Paragraphs full of numbers lose people," says Amara, who is prototyping a budgeting app. She wants her chat assistant to answer a loan question with a chart the user can adjust.

That design appears in `copilot-kit-ag-ui/`, a Claude Managed Agents quickstart in Anthropic's claude-quickstarts repository. It puts a personal finance assistant in a CopilotKit chat over the AG-UI protocol. The upstream npm adapter `@ag-ui/claude-managed-agents` maps each chat thread to a managed session, the server-side session of an agent Anthropic runs, and streams replies token by token. When the agent wants to show numbers, it calls custom tools that render inline in the conversation as interactive charts: payoff timelines, growth projections, and budgets. The charts carry sliders that recompute client-side, so a user in Amara's prototype could drag one and see the figures change.